Why does `"titles"` need something extra when it's just a `thinking.display` value? Thinking titles, which stream short notes on Claude's progress during reasoning, aren't part of the standard Claude API yet. Experimental features and new model capabilities at that stage are reached early by naming them on the request, and for this Messages API feature the name is `thinking-display-titles-2026-12-01`, sent every time. Claude Platform calls that opt-in mechanism a beta header.